A production manager under deadline asks for a rough link between machine load and failed inspections, even though nobody can confirm that the two systems' clocks agree. The `root-cause-capa` skill in Anthropic's Claude for Manufacturing plugin tells Claude to decline: when time alignment cannot be verified, refuse to correlate. Falling back to approximate matching is ruled out, and so is softening it with a hedge.

The skill's illustrative example shows the wording. The historian export carries naive timestamps, and the plant's context block records a 47-minute skew between the historian and the MES that has not been re-checked since the export path changed in July. The example answer concludes: "A 47-minute error is larger than the window I'd be reasoning inside, so any correlation I drew would be unsafe." Findings that do not depend on the clocks are still reported.